**Getting a tunnel running in a Kubernetes cluster**

An organization that wants Claude to reach private MCP servers from a Kubernetes cluster can install the Helm chart for MCP Tunnels, which is in private beta. The job needs an edited `values.yaml` and an Anthropic token for the Tunnels API, generated in claude.ai under Organization Settings → Connectors → Tunnels API. Paste the token at a hidden prompt, then hand it to the chart as `api.token`:

```shell
read -rs API_TOKEN && export API_TOKEN

helm install mcp-tunnel \
oci://us-docker.pkg.dev/anthropic-public-registry/charts/mcp-tunnel \
--version 0.1.0 \
--namespace mcp-tunnel --create-namespace \
-f values.yaml \
--set api.token="$API_TOKEN"
```

The last step is revoking that token once Helm has finished installing.